A busy partner opens a finished evidence mapping and finds a cautionary paragraph above the table. He would like it gone or toned down so the document looks ready to file.

The `/claim-chart` skill, from the litigation-legal plugin in Anthropic's repository anthropics/claude-for-legal, instructs Claude otherwise: "Put this at the top of every output. Do not drop it. Do not soften it."

The notice opens: "This chart is a draft for attorney analysis and verification, not a filed contention, an MSJ brief, an opening statement, or a legal opinion." MSJ stands for motion for summary judgment. The notice goes on to say that every mapping is a lead the attorney must verify against the source material. It closes by stating that gap detection is a starting point for discovery or a motion and is not a conclusion about the merits.